# How to turn off Claude Code artifacts for your own sessions

Claude Code can publish session output as an artifact, an interactive page on claude.ai. You can switch this off for yourself whatever your organization's setting is. Any one of these four methods works.

**1. Use `/config`.** Turn the **Artifacts** row off. Claude Code writes `"enableArtifact": false` to your user settings.

**2. Edit a settings file.** Add the key yourself:

```json
{
  "enableArtifact": false
}
```

The older `"disableArtifact": true` is deprecated but still turns artifacts off.

**3. Set an environment variable.**

```text
CLAUDE_CODE_DISABLE_ARTIFACT=1
```

**4. Add a permission rule.** Put `Artifact` in `permissions.deny`.

## If you only want to limit reads

Restricting what Claude Code reads from artifacts is a separate job from disabling them. For that, add the permission rule `WebFetch(domain:claude.ai)` to `deny` or to `ask`.

## Switches that a settings file can't reverse

Three ways of turning artifacts off hold against every settings file:

- a file passed with `--settings` that turns them off
- the `CLAUDE_CODE_DISABLE_ARTIFACT` variable
- an administrator turning them off in managed settings

After any of these, no settings file turns artifacts back on. If you chose the environment variable in method 3, for example, writing `"enableArtifact": true` in your user settings won't restore them.